# Choosing a Google Cloud credential file for the self-hosted Agent Proxy

Use this guide when Claude Code's self-hosted Agent Proxy will take its Google Cloud identity from a file, for example because it runs on a machine outside Google Cloud.

**Does the proxy need an identity at all?** Only if its secrets file pulls values from Google Cloud Secret Manager or has entries that add Google Cloud tokens to sessions' requests. If so, give it a service account. A person's sign-in is the wrong choice. The proxy follows the lookup that Application Default Credentials use.

**Which kind of file?** Three kinds are accepted:

- A service account key.
- Workload Identity Federation.
- Service account impersonation, provided that its source is a service account key or Workload Identity Federation.

**If you pick federation, where does its token come from?** It has to come either from a file or from a URL on a loopback or link-local IP address. A federation setup with an AWS, executable, or certificate source is refused.

**Will the proxy create ID tokens with federation?** In that case the file must contain `service_account_impersonation_url`, and the federated principal must hold the Service Account Token Creator role on the service account.

**Are you using impersonation?** The source credentials then need Service Account Token Creator on the service account being impersonated.

**How does the proxy get the file?** Set the `GOOGLE_APPLICATION_CREDENTIALS` environment variable to the file's path. A successful start proves nothing about the file, because the proxy comes up even when the file is bad. Send a test request after configuring it.